**Immediately stale or fresh for a while: MCP result freshness**

A Model Context Protocol server that wants a result treated as stale on arrival sends 0, after which the client MAY fetch again each time it needs the data. A server that expects the result to hold sends a positive number, such as 5000, and the client SHOULD regard its copy as fresh for 5000 milliseconds after receipt. Both signals travel in the `ttlMs` field, as laid out in SEP-2549 (created 2026-04-09, Final status, later protocol changes not reflected).